A senior associate wants review notes that she can match line by line to her document database. Step 2 of the privilege-log-review skill in Anthropic's claude-for-legal litigation-legal plugin goes through the privilege log entry by entry, identifying each by entry number and Bates number (the identifier stamped on discovery documents):

```
Entry [N] ([Bates]): [✅ Priv | ✅ Priv + ⚠️ Flag | ❌ Not priv (assessed)]
[If ✅ (no flag): one-line reason]
[If ✅ + ⚠️: keep designation; the specific question the attorney needs to answer; evidence cutting each way]
[If ❌: one-line reason — but the designation stays on the log until the attorney removes it]
```

A confidently privileged entry gets a one-line reason. An uncertain entry keeps its designation and carries the attorney's question with evidence on both sides. A confidently non-privileged entry gets a one-line reason, and its designation remains until she or another attorney removes it.